A CTO at a language school is weighing a proposal for queues, pollers and a token broker around the company's Zoom integration. It is a lot to build, and she wants to know whether her situation calls for it.

The Zoom plugin for Claude lists four situations in which to use its High-Volume Meeting Platform pattern. It recommends the pattern when multiple workers or services create meetings concurrently, when durable event processing is needed, when missed webhook events are unacceptable, or when a degraded-but-safe mode is needed during Zoom or network instability. She can compare her system against each one. If several of her services book lessons at the same time, the first condition applies. If a lost webhook, meaning an event notification from Zoom, cannot be tolerated, the third applies. The partner-built plugin is in Anthropic's knowledge-work-plugins GitHub repository.